**Q: Our long-running agent keeps defining tools mid-conversation and just hit `available_tools_limit_exceeded`. What are the ceilings?**

With inline tool definitions on the Claude Messages API (beta header `inline-tools-2026-09-15`), that value appears in `error.details.error_code` of a 400 error when any one of four limits is crossed:

- After any message, over 10,000 deferred tools (declared with `defer_loading: true`) are available.
- After any message, over 10,000 tools defined after the first user message are available.
- After any message, the still-available definitions sent after the first user message add up to over 4 MB (4,194,304 bytes).
- The rendered tool text exceeds 4 MB (4,194,304 bytes).

The first three are measured after any message in the conversation, so look beyond the last one when you search for the cause.